**Q: My payload looks right, yet the EFS data controls API rejects the end customer's encryption key with HTTP 400. Should I keep debugging the request?**

Check two preconditions first. With Enterprise Frontier Safeguards (EFS, in beta) on Claude Models on Google Cloud (Google managed), a platform can set a key or bucket that an end customer holds on that customer's user profile, using the beta data controls API. The call returns a 400 error until both of these are true:

1. The end customer has proved that they own the Google Cloud project that holds the key or bucket.
2. Anthropic has approved the end customer.

One without the other isn't enough. A customer with approval but no ownership proof still gets the 400, and so does one with proof who is waiting on approval.